Searching the storage setup for five separate role definitions, a developer at a bike-share company finds only one block and suspects a truncated file. The company uses a Claude-based rider-support chat.

Nothing is missing. In `customer-bucket-setup.tf`, the Terraform file for a customer-held Amazon S3 bucket under Enterprise Frontier Safeguards (EFS) on Claude Platform, a single resource loops over `local.roles` and produces `ingest`, `read`, `maintenance`, `media-erasure` and `verify`. The excerpt below omits the trust policy:

```hcl
resource "aws_iam_role" "anthropic" {
  for_each   = local.roles
  depends_on = [aws_s3_bucket_policy.retention]

  name        = "anthropic-efs-${local.role_digest}-${each.key}"
  description = each.value.description
}
```

`role_digest` is 20 characters made from the organization id, any user profile ID and the bucket name. Because of `depends_on`, the roles are created only after the bucket policy. The copy in Anthropic's documentation is for review and holds a placeholder for Anthropic's AWS organization ID. The developer should run only the file that comes from the Claude Console.